# Design note: a verification turn before cleanup in Claude Managed Agents

A Claude Managed Agents session that fixes failing tests ends its turn with a report of success. The Claude Cookbook tutorial of April 8, 2026 advises against accepting that report unchecked. An agent can over-fix, or regress something, between its last test run and the end of the turn, so the design adds a second turn that checks the final state.

**Mechanism.** Tasks reach a session as `user.message` events, and the same session accepts another one after a turn has ended. The follow-up asks the agent to re-run every assertion and print the final file. In the Python SDK:

```python
with client.beta.sessions.events.stream(session.id) as stream:
    client.beta.sessions.events.send(
        session_id=session.id,
        events=[{
            "type": "user.message",
            "content": [{
                "type": "text",
                "text": (
                    "Re-run every assertion from "
                    "/mnt/session/uploads/test_calc.py against your final "
                    "calc.py, then cat /mnt/session/outputs/calc.py."
                ),
            }],
        }],
    )
    for ev in stream:
        match ev.type:
            case "agent.message":
                for b in ev.content:
                    if b.type == "text":
                        print(b.text, end="")
            case "agent.tool_use":
                print(f"\n[{ev.name}]")
            case "session.status_idle" if ev.stop_reason and ev.stop_reason.type == "end_turn":
                break
            case "session.status_terminated":
                break
```

**Reading the result.** The loop is the same one used for the first turn. It prints message text and tool names, and it stops on an `end_turn` idle or on termination. The tutorial's own verification step calls `stream_until_end_turn(client, session.id)`, the cookbook's packaged version of this loop from `utilities.py`.

**Cleanup order.** Archiving should not follow the loop directly. The session record may still show `running` for a moment after the idle event, and `archive()` would then answer with a 400. The cookbook's `wait_for_idle_status(client, session.id)` helper polls `sessions.retrieve` until the status settles, and `client.beta.sessions.archive(session.id)` comes after it.